# Reference: Network Labels in `tres-export-3rd-party-contacts`

The `tres-export-3rd-party-contacts` skill, part of the TRES Finance plugin for Claude Code, exports unidentified counterparty addresses taken from the TRES GraphQL query `accountTxsSummary`. That API returns no network field. The skill fills the gap by inferring each network from the format of the address, a method it calls a best-effort heuristic.

| Address starts with | Further condition | Label |
|---|---|---|
| `0x` | 42 characters, hex | EVM |
| `KT1` | none | Tezos (contract) |
| `tz1`, `tz2`, `tz3` | none | Tezos |
| `T` | 34 characters, base58 | Tron |
| `bc1`, `1` or `3` | 25–62 characters | Bitcoin |
| `r` | 25–35 characters | XRP Ledger |
| `cosmos1` | none | Cosmos |
| `osmo1` | none | Osmosis |
| `terra1` | none | Terra |
| `addr1` or `stake1` | none | Cardano |
| `bnb1` | none | BNB Beacon Chain |
| `G` | 56 characters | Stellar |
| `D`, `A`, `L`, `M` or `ltc1` | 26–35 characters | Litecoin/Dogecoin (best guess) |
| anything else | no rule matches | Unknown |

Some rules depend on a prefix alone, while others pair the prefix with a length, and in two cases with a character set as well.

Two labels are less precise than the rest. "EVM" is intentionally broad, because a `0x` address could be on Ethereum, Polygon, Arbitrum, Base, Avalanche, BSC or any other EVM-compatible chain, and the address alone cannot distinguish among them. The Litecoin/Dogecoin label covers two networks at once and is explicitly marked as a best guess.